**Switched a colleague's role to "Custom" in Claude Enterprise and now their features are greyed out. What broke?**

Check whether they belong to a group. In a Claude Enterprise organization, a member whose role is set to "Custom" gets permissions through groups that are assigned to custom roles. If the member isn't in any group, they have no custom role permissions, so every feature that requires a permission appears greyed out or hidden. To fix it, add them to at least one group that's assigned to a custom role. The same rule applies to everyone you migrate: each "Custom" member needs at least one such group. You can see a member's group assignments on Organization settings > Members.